`GET /state` on the Agent Battle bot server (anthropics/cwc-workshops) returns a JSON snapshot of the Minecraft bot. It has twelve top-level fields, and `equipped` splits into the hand and four armor slots.

```jsonc
{
  "connected": true,
  "position": {"x","y","z"},
  "health": 20, "food": 20,
  "time_of_day": 6000,
  "dimension": "minecraft:overworld",
  "inventory": [{"name","count","slot"}],
  "equipped":  {"hand", "armor": {"head","torso","legs","feet"}},
  "nearby_blocks":   [{"name","pos","distance"}],
  "nearby_entities": [{"name","type","pos","distance"}],
  "busy": false,
  "last_error": null
}
```

The values shown are examples, and the quoted keys inside braces indicate the shape of each nested object.